**Q: I'm new to this, but my impression is that letting Claude drive a browser or desktop is a different security problem from an ordinary API integration. Is that right?**

Yes. Anthropic's May 2026 article "Best practices for computer and browser use with Claude" says computer use agents interact with untrusted content by design. In a typical API integration, you as the developer control the inputs. With computer use, the model's inputs are the open internet and whatever software the agent is navigating. Any screenshot, webpage or application UI that it processes could carry adversarial instructions meant to hijack the agent's behavior. The article names hidden text, manipulated images, deceptive UI elements and social engineering attempts as forms these can take, and calls the attack surface fundamentally different.